A sports analyst's assistant wrote a Windows program that plays match footage into the coaching staff's Zoom meeting. The colors are fine, but the players jerk across the field and the coaches can't follow the movement.

According to the send-raw-data guide in the Zoom plugin (anthropics/knowledge-work-plugins repository), choppy video sent through the Zoom Meeting SDK for Windows comes from wrong frame timing. The fix is to match the frame rate, in frames per second (FPS), that the SDK suggests. The SDK suggests a resolution and frame rate based on the network and delivers them to the video source's `onPropertyChange` callback, where the guide stores them:

```cpp
void onPropertyChange(IList<VideoSourceCapability>* caps, VideoSourceCapability suggest) override {
    target_width_ = suggest.width;
    target_height_ = suggest.height;
    target_fps_ = suggest.frame;
}
```

The suggested FPS is `suggest.frame`, so the assistant paces the sending loop by `target_fps_`.